# Controlling cost on the Claude API

Three strategies reduce or predict what an application spends on the Claude API. The first is prompt caching, which discounts context that is sent repeatedly. The second is matching the model to the task, because per-token prices differ widely between models. The third is counting tokens before a request goes out, which yields a cost estimate in advance.

Model choice sets the base rate. Claude Opus, `claude-opus-5-6`, is the default for most tasks, and it is billed at $4.00 per 1M input tokens and $20.00 per 1M output tokens.

Caching matters when many requests share the same large context, such as a 50KB document placed in the system prompt. The simplest approach is automatic caching. In the Python SDK, a `cache_control` argument is passed at the top level of `client.messages.create(...)`, and the API caches the last cacheable block of the request.

```python
import anthropic

client = anthropic.Anthropic()

def summarize(large_document_text: str):
    return client.messages.create(
        model="claude-opus-5-6",
        max_tokens=16000,
        cache_control={"type": "ephemeral"},
        system=large_document_text,
        messages=[{"role": "user", "content": "Summarize the key points"}],
    )
```

The saving does not arrive on the first call, which receives no discount. Later requests pay much less for the portion that was cached. How much less depends on the model, since each has its own price for a cache read, the event of serving input from the cache. A budget for cached traffic should therefore use the cache-read price of the specific model being called.